The system prompt plays two different roles in the checks made by the Claude API's web fetch tool. As an origin for URLs it doesn't count: an address found nowhere else is not fetchable. As an origin for credentials it does count: an API key or password that appears there, or in the text of a user message, is treated as provided. A URL carrying an apparent credential that appeared only in a tool result gets `url_not_allowed`. Including that URL in a user message lets the fetch go ahead.